One question, asking the owner which posts they liked, stands in for performance data when analytics are not connected, and Anthropic's Small Business plugin counts the reply as a real signal. The aim is to find what worked, reuse its shape with a different subject, and build on current themes without devising a new strategy. That is how the social-content-engine skill directs Claude to respond when an owner requests "more" content for the calendar.